Imagine a document-analysis service built on Claude with forty client companies, none of which may reach another's uploads. A shared workspace fails here, since any key with access to it can access every file inside. The Files API answer is forty workspaces, a separate one for each tenant. If the service runs on Claude Models on Google Cloud (Anthropic managed) or Claude Platform on AWS, workspace access is governed by the cloud provider's IAM, and the team should check those rules first.